**To delete a custom skill on Claude Platform, I put `latest` at the end of the versions URL, correct?**

No. Any `DELETE` sent to `/v1/skills/{id}/versions/{version}` is Delete Version, the Skills API operation whose target is a single version of a skill. Removing the skill itself is done by Delete Skill, and its path ends at the skill ID:

```
DELETE /v1/skills/{id}
```

For a skill whose ID is `skill_abc123`, the request is `DELETE /v1/skills/skill_abc123`. The path has no `versions` segment and no version value. Both operations use the same HTTP method, so the path alone tells you whether you are removing a whole skill or one of its versions.